**Skills from my `--add-dir` folder stopped loading after I restricted setting sources. Why?**

Claude Code loads skills, commands and subagents from a flag-added directory through the `project` setting source. A setting source is one of the levels of configuration that a session reads, and you choose them with `--setting-sources` on the CLI or `settingSources` in the Agent SDK. Leave `project` out of that selection and all three types from the added directory go missing, so include it again if you want them back.

Bare mode is a separate thing to check. When Claude Code runs in bare mode, it skips the commands and subagents from a directory added with `--add-dir`.